**Briefing: B12 Website Generator in the Claude marketplace**

*What it is.* B12 Website Generator is a plugin listed in the Claude marketplace at claude.com/marketplace/plugins/b12-website-generator. It is powered by B12, and the listing, which also calls it an extension, gives hello@b12.io as the contact address. An "Add to Claude" link appears on the listing page.

*What it does.* The plugin uses AI to produce a website. Four kinds of work are named in its description: generating the site, designing it, writing its code, and writing its copy, meaning the text that visitors read on the pages.

*What B12 claims.* The statements about speed and quality are B12's own. Its listing opens with "Create a website in seconds!" and goes on to say that the extension allows a user to create "a professional, engaging, and user-friendly website in seconds using AI."

*What it needs from the user.* Two inputs are required before a website can be created. The first is a name for the project or business. The second is a description of that project or business, and B12 offers goals and structure as examples of what the description can cover, followed by "etc." to show that the list is open.

*What tools it lists.* A single tool appears under the listing's Tools heading: `generate_website`. No separate tools for design, code or copy are shown, although the plugin's description names each of those activities.